**Q: For simple, everyday coding chores, I suspect a bigger Claude model just costs more for the same outcome. Does that hold up?**

It does for routine work, according to Lydia Hallie's July 7, 2026 article "Choosing a Claude model and effort level in Claude Code." With both models at the same effort level (the setting for how much work Claude does), a larger and a smaller model will generally both get a routine task right. The larger one consumes more tokens on extra verification steps, and each token carries a higher price. Hallie concludes that dropping to the smaller model for routine stretches saves real money at no quality cost. She says the equation is different for harder, multi-step work.